Before a Monday meeting, a chief of staff at a logistics firm has to tell her colleagues in one minute what comes with a plugin they are considering. She wants a count of its parts and their names.

The plugin is FDE App, listed in the Claude marketplace as a Forward Deployed Engineer for Claude or Codex. Besides its connector, named "Fde App," it includes six named components: consult, help, map, plan, scope and start. According to the listing, start sets up the company, map records how it really runs, plan decides what to change, and scope specifies and rolls out a change. The other two are consult, which answers questions from the company's saved library and advises on decisions, and help, which explains what FDE App can do. Her one-minute summary is therefore one connector plus six components.